A `@claude steward` comment restarts Claude Code's PR Steward with the full limit after it exhausts the repository's limit for a bot's GitHub pull request and stops. Completing the remaining work by hand is the alternative. The message that announces this stop on a pull request from another service's bot is `Claude PR Steward: I've used up this repository's limit for a bot's pull request, so I've stopped.`